**Files that remain after a Cowork task is deleted**

A file that Claude wrote or edited in a folder the member connected to a Cowork (local mode) task stays on the computer after Claude Desktop cleans up inactive tasks under the HIPAA configuration. Artifacts, scheduled tasks, and project files stay too. Automatic deletion doesn't reach either location, so the organization has to secure and delete that data itself. The two locations are the member's connected folders and the Cowork files folder, whose default path is `~/Claude`.